An IT lead at a retailer hears colleagues say that rolling out agents to several departments must take a long time and force staff into new tools. She looks for an example of how fast one company moved and where its agents were connected.

Rakuten's rollout of Claude Managed Agents is such an example. According to Anthropic's July 2026 article, when Claude Managed Agents arrived, Rakuten deployed agents across four functions, namely product, sales, marketing, and finance, inside a week. The agents were plugged into Slack, Microsoft Teams, and the company's own task system.

The deployment belonged to Rakuten's "AI-nization," its company-wide effort to infuse AI into everything it does for customers, business partners, and employees. The one-week figure describes Rakuten's own experience, so the IT lead should quote it as one company's result.